A developer building a planner for outdoor weddings needs an assistant that can check current conditions in a city. It should have no shell, no file access and no web browsing, only that single lookup.

In Claude Managed Agents (beta), this is an agent with one custom tool, an operation that your own code runs when Claude requests it. The tool goes in the agent's `tools` list with `"type": "custom"`, a `name`, a `description`, and an `input_schema`. In Python:

```python
agent = client.beta.agents.create(
    name="Weather Agent",
    model="claude-opus-5-6",
    tools=[
        {
            "type": "custom",
            "name": "get_weather",
            "description": "Get current weather for a location",
            "input_schema": {
                "type": "object",
                "properties": {
                    "location": {"type": "string", "description": "City name"},
                },
                "required": ["location"],
            },
        },
    ],
)
```

This `claude-opus-5-6` agent has `get_weather` and no built-in tools, because the list does not include the `agent_toolset_20260401` toolset.